**Some of my Claude batch requests errored with `invalid_request_error`. I copied the params from my streaming code. Should I just retry them?**

Fix them before you retry. In a Message Batch on the Claude API, each `errored` result includes an error type, and `invalid_request_error` means that something in the request's format or content isn't valid. Examples are a missing `max_tokens` or a field that batches don't support, like `stream`.

Since your params came from streaming code, check for `stream` first and remove it, then confirm that `max_tokens` is present. Once the requests are corrected, send them again by putting them in a new batch. You aren't charged for errored requests.